**Detecting reasoning lost to a model switch**

A developer may want a visible failure whenever a fallback model loses earlier reasoning, as happens when `thinking` blocks from Claude Fable 5.1 are replayed to Claude Opus 5. The Claude API's strict mode for history edits does not supply that signal. As of 2026-09-03, unreadable blocks are dropped by the model check, which has no error option, and the call succeeds. The strict mode surfaces edits to the conversation, not model switches. That mode is `prefix_mismatch_behavior` with the value `"error"`.